**Platforms that offer background compaction**

Background compaction requests a conversation summary while the conversation keeps going, and it is available in beta through the Messages API on these platforms:

- Claude API
- Amazon Bedrock
- Amazon Bedrock (bedrock-runtime)
- Claude Platform on AWS
- Claude Models on Google Cloud (Google managed)
- Microsoft Foundry, both hosted on Anthropic and hosted on Azure

Supported models differ by platform. Claude Opus 5.6, for example, is listed for the Claude API but not for Microsoft Foundry (hosted on Azure). The required beta is `compact-2026-09-04`.